A developer's terminal and code repository are where this tool does its work: it is an agentic coding tool, meaning it acts as an agent on coding tasks, and it resides in those two places. That is how Anthropic characterizes Claude Code in its introductory on-demand webinar, "Claude Code: Foundations".